**No author listed for a plugin that came from Git**

Plugins synchronized from Git typically show no creator in the Claude Enterprise Plugins API, because a missing creator record is returned as `null`. Plugins that a person made in claude.ai carry the type `user_actor` with a `user_id` and an `email_address`, and that address can itself be `null`. Plugins made with an API key carry `api_actor` and an `api_key_id` prefixed `apikey_`. Types beyond these two might also turn up. All of this is read from the plugin's `created_by` field.